**Matching tool outputs to the calls that requested them**

When Claude requests two tools in one turn, each output has to be tied to the right request. Every call comes with an identifier of its own: in a Claude Cookbook run on Claude Sonnet 5.5, the `weather` call was `toolu_016w2JwNyoLzMzEVbLpH62xJ` and the `news` call was `toolu_01VbrLTn6hoqbSCzFdsJSTYm`. That identifier is the `id` of the `tool_use` block, next to its `name` and `input`, and Python code copies it into the `tool_use_id` field of the corresponding `tool_result`.

```python
{
    "type": "tool_result",
    "tool_use_id": "toolu_016w2JwNyoLzMzEVbLpH62xJ",
    "content": json.dumps({"temperature": 62, "condition": "Cloudy"}),
}
```